The binder-gauntlet skill in Anthropic's anthropics/life-sciences repository gives literature pass marks for designed binder–target complexes after re-prediction. Interface pAE, an interface confidence measure, should be < 10. DockQ, which measures agreement with the designed pose, is "medium" at ≥ 0.49 and "acceptable" at ≥ 0.23. Binder Cα RMSD to the design should be ≲ 2 Å. One caveat applies: the pAE < 10 mark is calibrated for AF2 initial-guess, so for any other predictor the skill says to report the value beside the controls' values rather than treat 10 as a pass line.